**Examining a three-day traffic spike minute by minute**

Three days of Claude usage at one-minute resolution won't fit in a single request, because that resolution caps the range at 24 hours. The span has to be divided into at least three calls. Each call also needs an explicit `ending_at`, as does any bucketed query, whether by minute, hour, or day. In the Usage and Cost Analytics API (beta), the end time is required whenever `time_bucket_width` is set, and the 24-hour cap comes with `time_bucket_width=1m`.